**Is the promptable label on a Claude Platform offering just paperwork?**

*We're offering Enterprise Frontier Safeguards (EFS) to customers, and I assumed "promptable" or "non-promptable" was a descriptive tag with no practical effect. Wrong?*

It has practical effects. The classification of an offering sets two things: which of your own customers (end customers) you can serve, and how many user profiles you need.

An offering is promptable when end customers give Claude open-ended instructions and get open-ended output. It is non-promptable when it reliably limits one or both. With EFS on Claude Platform, for instance, a promptable offering can serve only eligible end customers, while a non-promptable one can serve others too. Settle the classification first, since your customer reach and your user profile count both follow from it.